**Q: I've tried every guest setting I can find, and Claude Tag still says "This channel is shared among several Claude workspaces, so Claude cannot respond here." Which setting am I missing?**

None, because this refusal isn't about guests. Claude Tag (Claude in Slack) posts it when a channel is shared across more than one Slack workspace in your Enterprise Grid and those workspaces are paired to different Claude organizations. In that arrangement no single organization's settings cover the channel, so Claude declines regardless of the guest policy or any scope setting, meaning anything you configure for the channel, its workspace, or the **Slack** page. Move the conversation to a channel that belongs to a single workspace, or to a DM.